After twenty years of running conferences, an event planner writes down everything she knows about building a run-of-show schedule. The result is one unbroken page of prose, and she wants Claude to follow it. Anthropic's guide to creating Skills, dated November 19, 2025, covers how the main instructions in a SKILL.md file, the file that defines a skill, should be laid out: structured, scannable and actionable.

The tools it names are markdown headers, bullet points for options and code blocks for examples. The content should follow a clear hierarchy of six parts: overview, prerequisites, execution steps, examples, error handling and limitations. The planner would sort her page under those headers, list alternatives such as single-track or multi-track formats as bullets, and place a sample schedule in a code block.